At a property management firm, a leasing coordinator has built an app with Claude that pulls information from several company systems. Her colleague raises a question: could someone using the app reach records that their own account doesn't allow them to open? Vercel Connect is designed around that concern. Vercel's Claude Marketplace listing says Connect mints tokens, meaning access credentials, for the app. These tokens are short-lived and scoped, and they map back to a user's permissions. Because access follows the person using the app, the listing claims, "a user never accesses systems and data they shouldn't." Vercel Connect appears with Vercel Passport among Vercel's tools for governing and securing apps created with Claude.